**Grading method approval**

Grading method approval is the sign-off that follows a pilot, a small batch of graded cases, in an eval of a Claude-powered app. The app's owner is asked whether they would have scored any case differently, whether something they care about goes unmeasured, and whether something they don't mind is penalized. A different score on even one case means the rubric isn't ready. It is revised and shown on a fresh batch until the owner's judgment and the grader line up, followed by an explicit yes.